A site reliability engineer has rebuilt his monitoring collector over the weekend. The link from his Claude organization to that collector is switched off, and he wants to know it works before he switches it back on.

The Claude API has a beta Organization endpoint for testing a telemetry destination, meaning a registered OpenTelemetry destination:

```
POST /v1/organizations/telemetry_destinations/{destination_id}/test
```

It sends a single test span named `anthropic.test`, using the headers registered for the destination. The span goes out once with no retries, and the call reports how the destination answered. Disabled destinations can be tested too, which fits his case. The test leaves the destination's configuration, `state` and `delivery_health` unchanged, so it stays disabled until he changes it himself. He can search his collector for `anthropic.test` to confirm arrival.